Dana has just taken over administration of her company's Claude organization and wants a quick inventory of the labels that teams can attach to projects, with the most recent additions at the top so she can see what changed lately.

The Claude API's beta organization endpoints call these labels project tag keys, and the List Project Tag Keys endpoint returns them:

```
GET /v1/organizations/apps/project_tag_keys
```

The response lists the organization's tag keys newest first, so the ones Dana is most curious about appear at the start without any sorting on her side. The call covers the keys themselves. To look at one key in isolation she would append its ID to the same path, as `/v1/organizations/apps/project_tag_keys/{project_tag_key_id}`.